**Q: About a third of our fleet is on an older Claude Desktop build. Can I turn on per-plugin levels now and let those machines catch up later?**

Update every device first. In Claude Desktop on 3P, `"installationPreference": "by_plugin"`, which gives each plugin of a marketplace its own level, requires version 20.3155.0 or later. Earlier versions ignore the whole marketplace entry, which has two consequences. They add no plugins from the marketplace, even ones that you set to `"required"`. A device that already has the marketplace also keeps its plugins, including the ones that you set to `"not_available"`, the level meant to hide a plugin and stop loading it.

Until the rollout finishes, use a marketplace-wide value: `"available"`, `"auto_install"`, or `"required"`.